**The gateway already handles logins itself**

Oluwaseun, a developer at a travel agency, built an LLM gateway that runs its own sign-in. A colleague preparing the desktop profile asks him for an issuer and a client ID to fill in the identity provider settings, and he isn't sure that any are needed.

They aren't. In Claude Desktop on third-party (3P), `inferenceGatewayOidc` describes an external identity provider whose token the app sends to the gateway as the Bearer credential. It stays unset for a gateway that runs its own sign-in and serves this address:

```
<baseUrl>/.well-known/oauth-authorization-server
```

Oluwaseun confirms that his gateway serves that path under its base URL, and the colleague leaves `inferenceGatewayOidc` out of the profile. For setups that do use the key, it is deprecated in favor of `inferenceIdpOidc` with `inferenceCredentialKind: "external-idp"`, though it keeps working with no end date set.